The Claude Tag settings in effect in a Slack channel depend on the settings levels above the channel as well as on what the channel stores. The Claude API can return these resolved values in `settings` and state the origin level of each one in the members of `sources`. It will not resolve against a level that could not be read; the request ends with a 503 in that case. Setting the `include_inherited` query parameter to `true` on the beta endpoint `GET /v1/organizations/claude_tag/slack_channels` selects this behavior.